# Worked Example: Three plugin-dev Skills Against the Size Guidance

The skill-development skill in Anthropic's plugin-dev plugin for Claude Code names three skills in the same plugin as examples of best practices. It says that each demonstrates strong triggering and progressive disclosure, the practice of keeping `SKILL.md` lean and moving detail elsewhere.

**The guidance.** `SKILL.md` is always loaded when a skill triggers. It should stay under 3,000 words, ideally 1,500-2,000, and carry core concepts and overview, essential procedures and workflows, quick reference tables, pointers to references/examples/scripts, and the most common use cases. Files in `references/` load as needed and can each be large (2,000-5,000+ words). They take detailed patterns and advanced techniques, comprehensive API documentation, migration guides, edge cases and troubleshooting, and extensive examples and walkthroughs.

**hook-development.** Its `SKILL.md` has 1,651 words, inside the ideal range. Three `references/` files hold detailed content, alongside three `examples/` of working hooks and three `scripts/` utilities. Trigger phrases include "create a hook" and "add a PreToolUse hook".

**agent-development.** At 1,438 words, this `SKILL.md` is described as focused. The references include the AI generation prompt from Claude Code, and the skill supplies complete agent examples. Among its triggers are "create an agent" and "agent frontmatter".

**plugin-settings.** The references here show real implementations, multi-agent-swarm and ralph-loop, and the skill has working parsing scripts. Its specific triggers are "plugin settings", ".local.md files" and "YAML frontmatter".